The `Anthropic` constructor configures the Claude API client in the TypeScript SDK, and three forms cover the usual cases. With no arguments it resolves credentials from the environment, the preferred choice for local development. The `apiKey` option is only for when a specific key must be injected. The `defaultHeaders` option carries `anthropic-workspace-id` for a key that is not scoped to one workspace.

```typescript
new Anthropic();
new Anthropic({ apiKey: "your-api-key" });
new Anthropic({ defaultHeaders: { "anthropic-workspace-id": "wrkspc_..." } });
```